A solar-quoting company plans failover: if its Claude API path has trouble, installers' requests move to its second organization on Claude Platform on AWS. In the first drill, the rerouted requests carrying an installer's customer ID come back as `400`.

Those IDs are user profiles, per-customer records that were created in the Claude API organization. Both services check the ID on every request, and outside Microsoft Foundry the check can fail when the request and the user profile come from different organizations. Common ownership doesn't change that, so the AWS-side request can receive an `invalid_request_error` even though one company holds both organizations.

The fix goes through Anthropic. Ask the account team to have the organization that created the user profiles share them with the other one, then repeat the drill with a real `uprof_` ID.